Parallel tasks are supported in Claude Code cloud sessions, the sessions that run on cloud infrastructure with GitHub code. Because every task has its own isolated environment, Claude can work on several different issues or repositories simultaneously. Each task proceeds independently and results in its own pull request when complete. Two or more tasks may also target the same repository at the same time.